`/claude-api managed-agents-secure` is a command that runs inside Claude Code. It takes a Claude Managed Agents agent and compares that agent's settings with the security guide that Anthropic has published. The command is typed at the Claude Code prompt exactly as follows:

```
/claude-api managed-agents-secure
```

The reference point for the comparison is Anthropic's published security guide, and the thing being examined is the configuration of the Managed Agents agent.